`/singlestore-local` is a slash command in the SingleStore plugin for Claude Code. Its job is to explain how to run SingleStore Free in Docker for local development. The plugin is made by SingleStore, and its description in the Claude plugin marketplace names local Docker helpers among the features that it provides.

```
/singlestore-local
```